Fine-grained tool streaming is a Claude API feature that streams tool inputs as they are written. Because the input arrives while it is still being produced, the JSON that a client receives can be partial or invalid. Client code that uses fine-grained tool streaming has to handle both of those cases.